Git-synchronized marketplaces take new plugin versions from the repository: change the files there, and the next synchronization stores the version. Someone who manages the marketplace can start a synchronization in claude.ai, while the Claude Plugins API cannot start one. Plugins of this kind can receive the scan reason `scan_invalid_archive` when two paths differ only in letter case, as `Read.md` and `read.md` do.